**Q: Ran `go install` for Anthropic's CLI, and now my shell can't find `ant`. Where did it go?**

`go install` puts the `ant` binary in `$(go env GOPATH)/bin`, and that directory may be missing from your `PATH`. If it is, add it:

```bash
export PATH="$PATH:$(go env GOPATH)/bin"
```

If the binary isn't in that directory at all, check two things. Installing the `ant` CLI from source requires Go 1.26.11 or later, and the package path has to match exactly, including the `/v2` segment:

```bash
go install github.com/anthropics/anthropic-cli/v2/cmd/ant@latest
```

Once the shell finds the binary, `ant --version` shows which version you built. An `org:admin` sign-in to a Claude Console organization needs the latest one.